**How four API endpoints become two MCP tools**

A made-up meeting room API used in Claude Academy's MCP server course has four endpoints, yet staff bring Claude just two tasks: finding an available room and booking it. The MCP server that gives Claude its tools follows the tasks. Cancelling through `DELETE /bookings/{id}` serves neither one, so that endpoint is left without a tool. Adding a booking through `POST /bookings` is the job of `book_room`. Listing rooms with `GET /rooms` and checking a day's bookings with `GET /bookings?day=` are both needed to locate a free room, and they are combined in `find_available_rooms`.